**Q: How does the Zoom plugin's podcast example keep its layout current while a meeting runs?**

The `PodcastLayout` class, from the Zoom plugin's immersive-mode guide in Anthropic's knowledge-work-plugins repository, listens for the `onParticipantChange` event. Its `start()` method begins immersive mode, draws a gradient background on a canvas and lays out the participants: a single host is centered, and with two or more participants the first two are placed side by side. Each time the event fires, the listener re-fetches participants through `getMeetingParticipants()` and redraws the layout. Its `stop()` method calls `closeRenderingContext()` to exit immersive mode.

```javascript
zoomSdk.addEventListener('onParticipantChange', async () => {
  const { participants } = await zoomSdk.getMeetingParticipants();
  await this.layoutParticipants(participants);
});
```